**Q: We rebranded, and the old decks are still floating around our drives. How does the Brand Voice plugin keep them from shaping our guidelines?**

Pre-rebrand materials found after a rebrand are one signal of the STALE category in the discover-brand skill of Tribe AI's Brand Voice plugin. STALE covers outdated content superseded by newer versions, and its trust weight is 0.1, with the instruction to flag it for review and not rely on it. Three other signals lead to the same label: an older version when a newer one exists, a document explicitly marked as deprecated, and content more than 2 years old without updates. "Brand Guidelines v1.0" is STALE when v3.2 exists, for example.